"Every click answers (pressed, busy, done), optimistic UI with revert, content-shaped skeletons, instant route feedback and cheap motion" is a list of ways to make a React or Next.js web app feel responsive. These five techniques come from the Claude marketplace description of Thinh Le's plugin, Smooth UX, which presents them as its approach to responsiveness.